# Annotated design: an event-planning assistant on Claude Managed Agents

An office manager chats with an agent throughout the week about a company offsite. The agent keeps notes in files and posts updates to Slack. It runs on Claude Managed Agents, Anthropic's hosted agent service.

**Note 1: how the session starts.** The manager steers the agent through a series of requests, so the kickoff is conversational and no answer gets its own outcome. An outcome with a grading rubric belongs to a job that produces one checkable deliverable, such as a report or a dataset.

**Note 2: Slack.** A third-party service is reached through an MCP server. The Slack MCP server implies a credential, which is noted now and collected at session setup.

**Note 3: two permission policies.** A permission policy determines how a tool call is approved. The prebuilt toolset uses `auto`:

```yaml
type: agent_toolset_20260401
default_config: {permission_policy: {type: auto}}
configs: [{name: web_fetch, enabled: false}, {name: web_search, enabled: false}]
```

With `auto`, the server runs a call that it judges safe, denies a high-risk call and pauses one that it cannot judge. Any tool that a person must review first takes `always_ask` instead. The Slack tools come through `mcp_toolset`, which stays at its default of `always_ask`.

**Note 4: async tools.** These are on, following the general recommendation. The agent keeps working and answers messages while its tool calls run. An approval holds only the call it belongs to, so a Slack post awaiting the manager's review does not stop the agent from replying about catering. Async tools can add cost, some agents are better without them, and they can be turned off.